**Q: What columns are in the calendar that the catalyst-calendar skill builds?**

There are seven. The calendar view of the catalyst-calendar skill in anthropics/financial-services uses this table:

```
| Date | Event | Company/Sector | Type | Impact (H/M/L) | Our Positioning | Notes |
|---|---|---|---|---|---|---|
| | | | Earnings/Corp/Industry/Macro | | Long/Short/Neutral | |
```

Date, Event and Company/Sector identify what is happening, when and to whom. Type takes one of four values: Earnings, Corp, Industry or Macro. Impact is rated H, M or L. Our Positioning records whether the team is Long, Short or Neutral, and Notes is the final column. Building this table is the third step of the skill's five-step workflow.